**Q: I saved the Agent Proxy egress check script, ran it as is, and got "Set PROXY_HOST". What do I have to fill in?**

The script, `egress-check.sh`, tests the egress rule on self-hosted Claude Code runners that use the self-hosted Agent Proxy (public beta). Its values sit at the top:

```bash
PROXY_HOST='<proxy-host>'
PROXY_PORT=8443
API_IP='<api-ip>'
DNS_IP='<resolver-ip>'
UPSTREAM='<internal-upstream-ip> 443'
NODE='<node-or-host-ips> <port>'
KUBE_API='<kubernetes-api-ip> 443'
LOCAL_SSH='127.0.0.1 22'
DIRECT_API_OPEN=no
```

Three come with real values in the template: `PROXY_PORT` is 8443, `LOCAL_SSH` is `127.0.0.1 22`, and `DIRECT_API_OPEN` is `no`. Replace the angle-bracket placeholders in the others. When a value has the wrong format, as an unreplaced placeholder does, the script prints `Set` followed by the value's name and exits with status 2.